**Q: Our shop hasn't hooked Claude up to any of our systems. Am I right that the quote-build skill in Claude for Manufacturing can still price a job?**

Yes. The quote-build skill, which produces make-to-order quotes in Anthropic's Claude for Manufacturing plugin, runs with no connector at all. It works from the intake form for the job plus cost figures that you paste in. For each data source that might be absent, such as the ERP, purchase-order history, a planning export, routings or the plant's quote template, the skill defines a specific fallback. Many of those fallbacks carry a label or caveat, so the estimator can see where the basis is weaker. The plugin's README describes it as a reference implementation, provided as is and not actively maintained.